**My archived vault vanished from the list**

*A vault of mine was archived, and now it doesn't show up when I call `GET /v1/vaults` on the Claude API. I assumed the listing always returned every vault. Am I missing something?*

That assumption is the problem. The beta List Vaults endpoint skips archived vaults unless you ask for them, because its optional boolean query parameter `include_archived` defaults to `false`. Set it to `true` and archived vaults are included in the results:

```bash
curl "https://api.anthropic.com/v1/vaults?include_archived=true" \
    -H 'anthropic-version: 2026-10-21' \
    -H 'anthropic-beta: managed-agents-2026-04-01' \
    -H "Authorization: Bearer $ANTHROPIC_API_KEY"
```

Results remain paginated, so check `next_page` if the vault isn't on the first page.